**The conversation is huge, the context window filled up mid-turn, and there's no token. Can I just say "keep going"? We're on message threads, if that matters.**

With a full context window, shorten the conversation and start the turn again. That is the fix under Resumable Messages (beta on the Claude API) when an unfinished turn has no usable token and no room left. Starting again means sending no token and none of the turn's blocks.

Threads do matter. On a message thread, put the full conversation into a new create request unless the only thing you're doing is adding a `user` message, so a shortened restart needs a new create request. If a request that only adds a `user` message returns `thread_not_found`, send the full conversation in a new create request too.